**Choosing between `/subtask` and `/fork`**

To start a forked subagent in Claude Code, one that carries the conversation so far, the right command depends on the agent view setting. When agent view is turned off, `/subtask` is unavailable, and `/fork` takes over the job. If agent view has not been turned off, use `/subtask` followed by a task for a forked subagent. Copying the entire session into a new background session is what `/fork` does in that case.